A 3D print farm's agent waits on long slicing jobs. The developer's loop retries on every failure, which survives network drops but also spins forever when the API key is wrong.

In Claude Managed Agents sessions with async tools (created with `async_tools={"type": "enabled"}`), a stream can drop, and the server can end it with no error after several minutes without an event. A Python client reconnects until the turn is over, pausing 1 second each time. It re-raises an `anthropic.APIError` only for status 400, 401, 403 or 404, and retries on other API errors.

```python
while True:
    try:
        with client.beta.sessions.events.stream(session.id) as stream:
            if read_turn(stream):
                return
    except anthropic.APIError as error:
        if getattr(error, "status_code", None) in (400, 401, 403, 404):
            raise
    time.sleep(1)
```

`read_turn` is the developer's own function: it handles missed history, then the stream, and returns True at the turn's end.